Managed Agents sessions, according to Anthropic's "Agents that remember" workshop, are isolated by design. A memory store is a persistent store that an agent can read and write across sessions, and when none is attached, each session is a silo. Whatever the agent is told in one session is gone in the next. The workshop refers to this starting condition as the "goldfish" baseline.